Grace needs a sandboxed test script to talk to Docker's local socket, on her Mac and on a Linux server. Anthropic's Sandbox Runtime (srt) blocks Unix sockets by default on both platforms, but the ways to open them differ.

On macOS, `allowUnixSockets` is an allowlist of socket paths, so she sets it to `["/var/run/docker.sock"]`. Setting `allowAllUnixSockets: true` allows all sockets.

On Linux, `allowUnixSockets` is ignored, because blocking uses seccomp filters and seccomp can't filter by path. Her option there is `allowAllUnixSockets: true`, which disables the blocking rather than opening one path. The seccomp filters cover x64 and arm64 only. If seccomp isn't available, sockets are unrestricted and srt shows a warning, so Grace should watch for that warning on the server.